The Zoom plugin's Unreal lifecycle workflow document, in Anthropic's knowledge-work-plugins repository, lists a risk about how the Zoom Meeting SDK's Unreal wrappers relate to the native SDK. It warns that "Some wrapper methods are modified or newly introduced vs native SDK method behavior." The warning applies to some methods rather than all of them, and it covers two cases: methods that were changed and methods that the wrappers add.